`stage_campaign` receives two defining fields for every draft under the marketing-campaigns skill of the commerce-agents merchant agent. The skill tells Claude to give each draft one audience intent and one measurable the campaign is meant to move, passed as the audience and the objective. Audience and placement are written as intent. Because the targeting settings live in the host's system, Claude is told not to describe them as set.